**Worked example: a multi-batch dataset from file to SCVI registration**

Suppose a researcher has `data.h5ad`, a single-cell dataset with a `batch` column and recorded `donor` and `technology` values. She follows the data preparation reference in the scvi-tools skill of Anthropic's Bio-Research plugin.

Her first question is whether the matrix `adata.X` holds integers, since scvi-tools needs integer counts. She loads the file and runs the test, and she also prints the shape, dtype, minimum and maximum.

```python
import scanpy as sc
import scvi
import numpy as np

adata = sc.read_h5ad("data.h5ad")
print(f"X contains integers: {np.allclose(adata.X.data, adata.X.data.astype(int))}")
```

The values are integers. She filters cells and genes and saves the counts with `adata.layers["counts"] = adata.X.copy()`. With more than one batch, she takes the recommended route for highly variable genes: the `seurat_v3` flavor, which reads raw counts and picks genes that vary across batches.

```python
sc.pp.highly_variable_genes(
    adata,
    n_top_genes=2000,
    flavor="seurat_v3",
    batch_key="batch",
    layer="counts"
)
adata = adata[:, adata.var['highly_variable']].copy()
```

The last step is `setup_anndata()`, the function that registers data for the model. Its basic form needs only `layer="counts"`. She adds `batch_key` for the batch column in `adata.obs`, and passes donor and technology as categorical covariates.

```python
scvi.model.SCVI.setup_anndata(
    adata,
    layer="counts",
    batch_key="batch",
    categorical_covariate_keys=["donor", "technology"]
)
```

Had her covariates been continuous, she would have used the companion argument, as in `continuous_covariate_keys=["percent_mito", "n_genes"]`.